**Do I have to remember to check deadlines myself, or does anything in the `ip-legal` plugin run without me asking?**

One component runs unprompted. The `ip-legal` plugin in Anthropic's claude-for-legal repository distinguishes commands from agents: a command runs when you invoke it while working a matter, and an agent runs on a schedule. The scheduled agent is ip-renewal-watcher, whose default cadence is weekly. It watches the portfolio register, works out which renewals, affidavits and maintenance items fall due in the next 90 days, and posts a ranked deadline report. Its definition is in `agents/ip-renewal-watcher.md` inside the plugin.